Products that are powered by Claude and built for the needs of enterprise customers are the kind Anthropic says it lists for its partners. Getting a product considered takes a submission from the partner, after which Anthropic's team checks whether it is eligible. This submit-and-review process is how a partner's product comes to appear on Claude Marketplace.